**Which changes can be scripted, and which need claude.ai**

Devon, a platform engineer at a logistics firm, is writing a cleanup script. It should update the access packages that Claude uses in the company's Slack channels, swap out an old connector, and remove the packages nobody needs anymore.

These packages are Claude Tag Bundles: named sets of connectors, Plugins, repositories, credentials, and domains that Claude can use in a Slack channel or workspace. Devon's script can cover only part of the plan. Creating and editing a Bundle works both in claude.ai and through the Claude API's beta organization endpoints. Two actions are limited to claude.ai: changing a Bundle's connectors and deleting the Bundle.

Devon keeps creation and edits in the script. For the connector swap and the deletions, he has the script print a to-do list, and an administrator carries out those steps in claude.ai.